**I found one of our tokens in plain text inside an error message in `provider.log`. Is redaction broken in the Anthropic Terraform provider?**

No, this is a known limit of the redaction. When debug logging is on (`TF_LOG_PROVIDER=DEBUG`), the Anthropic Terraform provider hides two kinds of values in the API requests and responses that it logs. The first is the provider's own credentials. The second is every field that the schema marks as sensitive.

Redaction stops there. A secret that turns up in another place, such as a field without the sensitive marking or the text of an error message, can be written to the log as is. Your token took the second route. Check each log for such leftovers before you share it.